**When does Claude for Manufacturing save a dashboard's link, and what if saving fails?**

The skill writes the dashboard's line in the `## Dashboards` block of the Open work page when the dashboard is first created, and replaces it if a run has to create a new one. The write is targeted so that no other line or block changes:

```
put --block "Dashboards" --entry "<title>"
```

If the Open work page cannot be written in that session, the skill is told to report the URL and say *"The link was not saved to your Open work page: [reason]."* The dashboard remains findable, because the next run's lookup by exact title will still locate it.